Every agent event from a podcast-production tool lands in one warehouse table, and the analyst wants separate tables for agent activity, session lifecycle and timing. The developer has been maintaining a hand-written lookup from each event name to a table.

Claude Managed Agents makes the lookup unnecessary. Received event types use dot notation in the form `{domain}.{action}`, and the part before the dot is a namespace: `agent.*` (for example `agent.message`), `session.*` (`session.status_idle`), `span.*` (`span.model_request_start`) and `workflow_run.*` (`workflow_run.created`). In Python, splitting on the dot yields the table name:

```python
namespace = "session.status_idle".split(".")[0]  # "session"
```

Two more cases need a home. The stream echoes events the client sent, such as `user.message`, so a `user` group appears. The stream-only preview events `event_start` and `event_delta` have no dot at all; they are the one exception to the convention and never appear in `GET /v1/sessions/{id}/events`.